**What a successful Plugin upload reports back**

After a Claude Enterprise organization uploads a Plugin successfully, the HTTP 200 body covers several groups of information:

- Identity: `id`, `type`, `name`, `display_name`, `description`
- Versions: `latest_version_id`, `served_version_id`, `served_version_pinned`, `manifest_version`
- Contents: `components`, `content_scan`, `reach`
- Placement: `marketplace_id`, `owner`, `organization_installation_preference`, `organization_installation_preference_inherited`
- History: `created_at`, `created_by`, `updated_at`

Together these make up the Plugin object, whose `type` is `"plugin"`, returned by the Plugins API's Create Plugin endpoint, `POST /v1/organizations/plugins`. Claude Platform (Claude Console) organizations and organizations with HIPAA readiness enabled have no access to that API.